Shapes MCP connects Claude to live HR data and includes nine tools for time off and attendance, according to the Shapes plugin listing in the Claude Marketplace. Eight carry `time_away` in their names: `get_time_away_bookings`, `get_time_away_reasons`, `time_away_insights`, `get_time_away_reason_policies`, `get_time_away_policy_assignments`, `get_time_away_balance`, `get_time_away_days_grants` and `get_time_away_holidays`. The ninth tool, and the last one on the list, is `get_attendances`.